**Compliance API: sessions in the cloud**

The Compliance API began returning transcripts of cloud Cowork sessions, those started on claude.ai web or mobile, on August 3, 2026. The first endpoint lists sessions and the second returns one session's transcript:

```
GET /v1/compliance/apps/sessions/remote
GET /v1/compliance/apps/sessions/remote/{session_id}/messages
```

The release was a beta for Claude Enterprise organizations. It used the existing Compliance Access Key with the `read:compliance_user_data` scope. On August 26, 2026, the session endpoints left beta for Cowork and Claude Code sessions.